**Q: We refunded the same item three times last month. My partner says it's just three picky buyers, but I think it points at the product. Which way would the Small Business plugin read it?**

It reads it your way. The churn guidance in the review-reputation skill of Anthropic's Small Business plugin says that three refunds on the same SKU (one specific product listing) are "a product problem, not three unhappy people," which is why repeat refunds against one product are a Shopify pattern it has Claude surface. The guidance draws a similar link for partial or split shipments: they generate "where is the rest of my order" contacts a week or two later, so a rise in them is also worth flagging.